**Shipping to customers on different clouds**

*We sell software that calls Claude's Messages API, and each customer picks their cloud. Can I promise OpenTelemetry tracing regardless of which one they choose?*

For Messages API traffic, OpenTelemetry tracing is available on all seven supported platforms, with all models on each:

- Claude API
- Claude Platform on AWS
- Amazon Bedrock
- Amazon Bedrock (bedrock-runtime)
- Claude Models on Google Cloud (Anthropic managed)
- Claude Models on Google Cloud (Google managed)
- Microsoft Foundry

Limit the promise to the Messages API, though. Managed Agents tracing is listed on only three of the seven: the Claude API, Claude Platform on AWS, and the Anthropic managed Google Cloud offering. Span delivery is also best effort, so traces aren't a complete record of API usage.